LogMeIn Resolve is a platform for unified endpoint management (UEM) and remote monitoring and management (RMM). It serves two groups of users: internal IT teams and managed service providers (MSPs). A connector for it is listed in the Claude marketplace on claude.com, where it is presented as a way to manage devices, tickets and alerts and to start remote support from Claude.